"Too many re-renders" and "Invalid hook call" are the two React errors covered by the Debugging Guide in anthropics/riv2025-long-horizon-coding-agent-demo, an archived AWS re:Invent 2025 demo repository. For "Too many re-renders", the coding agent checks for `setState` in render, verifies `useEffect` dependencies, and looks for unconditional state updates. For "Invalid hook call", it ensures that hooks are at the top level, checks for conditional hooks, and verifies that the call is inside a functional component.